Serverless functions power a campsite-reservation widget, and its TypeScript author wants a parsed object from Claude without adding Zod to the project. A plain JSON schema for the booking already exists.

In the Claude TypeScript SDK, `jsonSchemaOutputFormat()` hands that plain schema to `parse()` for structured outputs, and the Claude API returns a response that conforms to it. No Zod install is involved.

```typescript
import { jsonSchemaOutputFormat } from "@anthropic-ai/sdk/helpers/json-schema";

const client = new Anthropic();

const response = await client.messages.parse({
  model: "claude-opus-5-6",
  max_tokens: 1024,
  messages: [{ role: "user", content: "Extract the booking: site Pine 4, bringing a dog." }],
  output_config: {
    format: jsonSchemaOutputFormat({
      type: "object",
      properties: { site: { type: "string" }, has_pet: { type: "boolean" } },
      required: ["site", "has_pet"],
      additionalProperties: false
    } as const)
  }
});
```

There is a trade-off. `zodOutputFormat()` validates the response, and `jsonSchemaOutputFormat()` does not. If the author later adds a night count with `minimum`, a constraint the API doesn't support, this helper won't catch a value below it, so the widget needs its own check.